An event-ticketing company's support agent runs on Claude Fable 5.1. The product manager asks whether live chats rewrite their own history, and the engineering lead asks how much reasoning would be lost if such rewrites were penalized. They expect one experiment to answer both.

Two setups are needed, both built on the beta header `thinking-binding-controls-2026-08-01` for preserved thinking, the Claude API's check that replayed `thinking` blocks match the conversation before them.

For the first question, production requests send only the header. Enforcement stays off, the model's input is unchanged, and on requests that get no error the failing blocks appear as `thinking_mismatch_allowed` entries. That finds edits at zero risk.

For the second, a test slice sends the header plus the opt-in field, so mismatched blocks are really dropped and the cost can be measured:

```json
"thinking": {"type": "adaptive", "block_binding": {"prefix_mismatch_behavior": "drop_block"}}
```